**Q: If I ask Claude on my Android phone to email my boss, does it fire the email off by itself? That makes me a little nervous.**

No, you are the one who sends it. Texts and emails in Claude on Android follow these steps:

1. Ask for a draft, for example "Draft an email to my supervisor about the project update."
2. Claude prepares the content and shows you a preview.
3. Tap the message card to open your messaging or email app.
4. Review the pre-filled content and change anything you want.
5. Send it as you normally would.

That gives you two chances to check the wording: once in the preview within the conversation, and again in the messaging or email app, where you can edit it.